A developer at a travel booking company maintains a monthly Claude spending report split by project. She plans to add more breakdown columns and wants to know which ones force a shorter date range.

In the Usage and Cost Analytics API's project reporting (beta, header `analytics-usage-cost-2026-08-24`), the limits on grouping by project or project tag depend on whether `group_by[]` also holds "another dimension". Four kinds of dimension are exempt from that label: `claude_project_id`, project tags, `cost_type` and `token_type`. Everything else counts, including `model`.

This grouping therefore has no other dimension:

```
group_by[]=claude_project_id
group_by[]=cost_type
```

This one has one:

```
group_by[]=claude_project_id
group_by[]=model
```

With `time_bucket_width` at `1d` or not set, the first can span up to 31 days and the second only 3 days. She can add `cost_type` or `token_type` without shortening her monthly range.